A user who finds that Claude Code will not let them set a goal with a completion condition should check the hook configuration, since goal evaluation is part of the hooks system. What counts for `disableAllHooks` is the value that results once settings precedence applies; if it is `true`, the command cannot be used. Managed settings are the other place to look, because having `allowManagedHooksOnly` set there produces the same outcome. Under either condition, `/goal` is unavailable.